The organization's domain list for the web tools, part of its web search and web fetch settings in the Claude Console, works together with each tool's own list in Claude Managed Agents. Once organization restrictions are set, `web_search` returns only results that both lists allow. `web_fetch` returns an error result when either list excludes the requested URL, and the same check covers any URL that a redirect leads to.